# Questions and answers about BM25 in RAG systems

These answers follow the treatment of BM25 (Best Match 25) in the Claude Academy course "Building with the Claude API", where it serves as the lexical search in a retrieval-augmented generation (RAG) pipeline.

**What does BM25 do with a query?**
It works through four steps in order. First it tokenizes the query, next it counts term frequency, then it weights the terms by importance, and finally it finds the best matches.

**Which documents come back at the end?**
The ones that contain more instances of the query's higher-weighted terms.

**Why is BM25 good at exact matches?**
Three properties explain it. Rare, specific terms get a higher weight. Common words that contribute no search value are ignored. Term frequency, and not semantic meaning, drives the ranking.

**For which queries does it stand out?**
Technical terms, specific phrases and IDs such as "INC-2023-Q4-011" are where it works especially well.

**How does it differ from semantic search?**
BM25 belongs to lexical search, the classic kind of text search that locates exact term matches. Semantic search takes another route, using embeddings and a vector database to locate content that is conceptually related to the question.

**Does BM25 replace semantic search?**
The course combines them. Semantic search grasps context and meaning, and lexical search guards against missed exact terms, so a system that uses both is more robust and copes with conceptual queries and specific lookups alike.